Stamp collectors photograph their albums and chat at length with an appraisal helper that runs on the Claude API. Replies start slowly, and the developer wants a checklist of what can be cut from each request.

Four cuts reduce uncached input tokens, which delay the first token on every call:

1. Delete prompt parts that appraisal doesn't use.
2. Audit instructions, skills and tool descriptions written for older models, using the `prompt-audit` subcommand of the `claude-api` skill.
3. Send photos at the resolution the task needs.
4. In long chats, use context editing, which clears older content on the server. Each clear restarts the cache at that point.

None of these is guaranteed to pay off. A cut can add a call or tokens elsewhere, so an eval on sample appraisals decides what stays. Edits to `system` or `tools` go in between conversations.